**Knowing which change moved the numbers**

If a frozen system prompt and a new way of delivering per-turn reminders land in the same commit, a shift in the measurements could come from either, and undoing one drags the other along. Teams adapting Claude API code to preserved thinking (the history check on Opus 5.5+, Claude Haiku 5.5 and other models) avoid both problems by separating the repairs. Every result then belongs to a single change, and every change can be backed out alone. The practice is named one cause per diff.